# Decision Guide: Should an MCP Server Depend on Sampling?

Sampling is the Model Context Protocol (MCP) feature, invoked with `sampling/createMessage`, through which a server asks the client for an LLM completion. SEP-2577, a Final Standards Track proposal created on 2026-04-14, scheduled its deprecation, together with Roots (filesystem guidance for servers) and Logging (server log messages), for the next specification release, planned at the time for June 2026.

**For a new server,** the SEP said that new implementations SHOULD NOT add support for deprecated features unless backward compatibility with existing counterparts requires it. Its reasoning supports leaving Sampling out. Core contributors singled out the three features in a meeting for having the weakest ratio of adoption to complexity. Each was judged to have viable alternatives outside the protocol, and MCP's defining model of resources, tools and prompts does not depend on any of them.

**For a server that already uses Sampling,** nothing forces an immediate rewrite. The SEP favored deprecation followed by removal partly because many clients and servers had already implemented the features and could keep them as they were through the transition, then stop at removal.

**Where security drives the decision,** Sampling deserves attention first. Of the three features, the SEP called it the most security-sensitive: routing server-requested completions through the client opens attack surface for prompt injection and data exfiltration, and removal lowers that risk.

**For a server that must keep Sampling after removal,** the negotiated protocol version decides the outcome. A connection that negotiates an older version containing the feature retains access through that version's schema. A connection on a version that has removed it has no access.

SEP-2577 records the plan as it was accepted. The current MCP specification and its changelog show the requirements in force.